**Q: I get that Anthropic operates Claude Platform on AWS, but does my stuff actually stay on AWS hardware? We've had our workspace for a while, if that matters.**

It does matter. In general, Anthropic uses AWS infrastructure to process your API requests, run model inference and store workspace content such as prompts, outputs, files, Skills and batches.

Older workspaces are the exception. If yours was created before September 18, 2026, 00:00 UTC, Anthropic might process requests, store data and run inference outside AWS. Compare your workspace's creation time against that cutoff to know which case you are in. For workspaces on either side of the date, the subservices involved might change without notice.